Helen administers Slack for a product group. Engineers complain that Claude's release summaries in their channel miss the planning documents and the code history, so they paste both in by hand. Helen has held back from linking more tools because she worries that teammates' personal data would become visible.

Claude Tag, the product for tagging Claude in from Slack, works with a channel's connections. These are the tools that an admin has linked for that channel, like GitHub or Drive. A channel with more connections produces more useful results, because Claude can join more sources together. The connections are scoped to the agent's identity, so granting them to a channel does not expose anyone's personal data. Helen can link GitHub and Drive for the engineers' channel so that Claude can draw on both.